Listing a file in `agent_identity.published_key_files` publishes a key without selecting it for signing. On a self-hosted Claude Managed Agents server, the setting (environment variable `CMA_AGENT_IDENTITY__PUBLISHED_KEY_FILES`) takes the paths of extra PEM public keys for the key set, and it's meant for rotating the key that signs agent tokens. The list reaches your web host after you give it to `export-issuer` and publish its files again. Following each key change, update the key set at every URL that serves your keys.